The Claude Cookbook includes a summarization recipe that shows an example implementation of legal summarization using Claude. Its address is https://platform.claude.com/cookbook/capabilities-summarization-guide. The use case it illustrates is summarizing legal documents with Claude to extract key information and expedite research, with applications in contract review, litigation prep, and regulatory work.